To find out how many input tokens a list of messages amounts to for Claude Sonnet 5.5, pass the list and the model ID to the token counting method of the Anthropic Python SDK, then read the `input_tokens` attribute of what it returns. The method is `client.messages.count_tokens`, called here on a client created with `anthropic.Anthropic()`:

```python
messages = [{"role": "user", "content": "List every valid ordering of the five talks."}]
result = client.messages.count_tokens(model="claude-sonnet-5-5", messages=messages)
print(result.input_tokens)
```